**Can I use my Anthropic API key to start Claude Code cloud sessions from a script?**

*We already keep an `sk-ant-...` key in CI. I assumed `claude -p` would take it when I send work to our self-hosted environment.*

It won't. Both `claude -p ... --environment`, which creates a cloud session in an environment, and `claude -p ... --cloud`, which posts a follow-up to an existing session, authenticate with a claude.ai OAuth token. API keys such as `sk-ant-xxxxx` aren't accepted for either call. Sign in with a claude.ai account by running `claude auth login` on the machine that runs the script. Self-hosted environments, where Claude Code cloud sessions run on a runner image you build and maintain, are in public beta on Team and Enterprise plans.